# A Kickoff Conversation About Cutting an Agent's API Bill

Priya owns a Claude-powered document classifier and wants it cheaper at the same accuracy. Marco is setting up the `/claude-api hillclimb` loop, which iterates against a fixed eval.

**Marco:** First, is lower cost the goal, or do you just want a cap on what this loop spends?

**Priya:** The goal. Cost per request down, accuracy held.

**Marco:** Then `_state.json` records this:

```json
"goal": {"target": "cost_usd", "direction": "lower", "hold": ["accuracy"]}
```

Next is scope. For a cost or latency target, model choice and the API parameters (`effort`, `max_tokens`, caching) usually matter most. I need each one explicitly in or out.

**Priya:** All in. Shall we begin by switching models?

**Marco:** Not first. With cost as the objective, the search has a set order. Caching health comes first and a prompt audit second. Third is a model × effort staircase walk. After that the model is frozen and we climb the prompt on it. Fifth is a down-left re-probe, and last is a registered joint confirm.

**Priya:** Who decides whether a cheaper variant is adopted?

**Marco:** Adoption gates do, and they are pre-registered.

**Priya:** And when do we stop? I've seen the general "until plateau" rule.

**Marco:** That one ends the loop when the target improves by less than a threshold, delta, for K rounds in a row, or when a guardrail metric such as your accuracy regresses outside noise. K is never below 3, as two flat rounds don't establish a plateau. The cost-focused loop has cost-specific stopping rules of its own, so we settle those before planning rounds.